**Modeling scan results in our data layer. What goes in the enum for `assessment`, and can it be non-nullable?**

Make it nullable. The Claude Enterprise Plugins API fills `content_scan.assessment` only once `content_scan.status` is `completed`. A scan that is still running has status `processing`, and one for which no result can be reported has status `errored`; both leave `assessment` as `null`.

For completed scans there are four values:

- `pass`: the scan found nothing.
- `warn`: a finding that does not block use, or a failed scan that was allowed in claude.ai.
- `fail`: a finding that blocks use.
- `unknown`: the scan gave no verdict.

Keep `unknown` and `null` separate in your model. The first comes from a finished scan, and the second means no completed assessment is being reported.